An Azure team expecting v2.0 tokens for the Claude API may decode one and find `1.0` in the `ver` claim. The explanation lies in the Microsoft Entra app registration that represents the Claude API audience for Workload Identity Federation, often an older registration that was reused rather than created for this purpose. Entra issues v2.0 tokens for a registration with `api.requestedAccessTokenVersion: 2` and falls back to v1.0 for one that has no value for `requestedAccessTokenVersion`.